**Reading a log of browser actions**

Siobhan supports an estate agency's listing tool and is building a viewer for its agent's browser activity. For each action she wants to show what ran and who asked for it.

Browser tool use blocks in the Claude Messages API, such as `BrowserCloseTabToolUseBlock` and `BrowserDoubleClickToolUseBlock`, share one layout. For the first of them it is:

```
type: "tool_use"
id: string
caller: ToolUseCaller
input: BrowserCloseTabInput
name: "close_tab"
toolset_name: "browser"
```

The `id` matches the pattern `^[a-zA-Z0-9_-]+$`, which allows letters, digits, underscores and hyphens. The `name` identifies the tool, "close_tab" here and "double_click" in the other block, whose `input` is a `BrowserDoubleClickInput`. `toolset_name` is `"browser"` in both. The `caller`, a `ToolUseCaller`, answers Siobhan's second question by stating which party invoked the call: the model directly, or a server tool on its behalf.